The head of research at an advisory firm is sizing up a portfolio add-on for Claude. She wants the exact list of analytical functions it offers so she can match them against what her advisors ask for.

The marketplace listing for the BlackRock Advisor Center connector names each of its tools, the individual functions it exposes in Claude. Seven carry the analyze prefix, and two others are named for comparing performance and projecting wealth:

```
analyze_characteristics
analyze_esg
analyze_fund_health
analyze_opportunities
analyze_portfolio
analyze_risk
analyze_scenarios
compare_performance
project_wealth
```

The listing gives these tools by name only. Its suggested way of working is plain-language prompts, such as "Stress test this portfolio against a 20% market drop." The analysis is advisor driven, and the connector does not provide investment advice or recommend or place trades.